To let a test run continue for minutes without blocking a Claude Messages API conversation, an application must cover several cases. The slow call gets an immediate running result, and its final outcome follows afterward as a late result. A call to the `wait` tool is held until there is news or time runs out. Calls that the application halts are ended explicitly, and an ended turn doesn't stop the program while work is unfinished. Code that handles all of this is an async tool loop. It needs a model that supports async tools and cannot use the SDK's tool runner.